Emre Yamangil, Principal Machine Learning Engineer at the personal injury legal AI company EvenUp, identified where the difficulty lies in his work: accuracy at scale, at a price firms can pay. Anthropic's customer case study quotes him: "Getting one case right is easy. Getting the hundred-thousandth case right at a cost a firm can actually afford is the hard part."